# `api.anthropic.com`: perimeter rule, not an `allowedEgressHosts` entry

In a Claude Desktop on third-party (3P) deployment that leaves non-essential telemetry (product-usage analytics) turned on, the network perimeter has to let traffic through to `api.anthropic.com`. Listing the host in `allowedEgressHosts` is unnecessary for this traffic, since it originates outside the sandbox in which the agent runs. The traffic is Claude Code's usage telemetry, one part of non-essential telemetry.